`hcls-stack-check` is a skill in the AWS Startups Solution Architecture plugin in the Claude marketplace. It reads the resource inventory of an AWS account, taken either from a live AWS Resource Explorer pull or from a local export. For each resource it reports two facts, and one of them is whether the resource's service appears on AWS's published list of HIPAA Eligible Services.